After a cURL call to the Claude Messages API returns, later lines of a shell script may need the reason the reply stopped, which tool-use loops read, and the number of tokens on each side of the exchange. Command substitution with `jq -r` copies those values from the captured reply, `$response`, into variables. The paths are `.stop_reason`, `.usage.input_tokens` and `.usage.output_tokens`:

```bash
stop_reason=$(echo "$response" | jq -r '.stop_reason')
input_tokens=$(echo "$response" | jq -r '.usage.input_tokens')
output_tokens=$(echo "$response" | jq -r '.usage.output_tokens')
```